**The PayFlow onboarding description in Anthropic's skills guide**

PayFlow is the product named in a sample skill description in Anthropic's "The Complete Guide to Building Skills for Claude", where the sample is labelled "clear value proposition". The description, a field in a skill's SKILL.md frontmatter, introduces an end-to-end customer onboarding workflow, lists the three things it handles, and ends with phrases that should trigger the skill:

```yaml
description: End-to-end customer onboarding workflow for PayFlow. Handles account creation, payment setup, and subscription management. Use when user says "onboard new customer", "set up subscription", or "create PayFlow account".
```